**Q: The instructions from our old shared project are now a skill, but it also had a pile of reference documents. Where should those live so everyone's Claude can use them?**

Put them in a OneDrive or SharePoint folder that the whole team can open. Claude Desktop connected to Claude for Government has no shared projects, so the shared folder takes over the job of holding the reference files.

With Microsoft 365 connected, Claude can read and search the files that each person can already open, which is why the whole team needs access to the folder. If your organization has set up Microsoft 365, a person connects it from **Plugins** in the sidebar by signing in with their Microsoft work account. Follow your agency's policies for sharing data.